To get a WorkOS OIDC connection to accept the ES256 ID tokens that Anthropic issues by default for the Sign in with Claude beta, make the change on the WorkOS side. Open the OIDC connection, go to **Advanced settings**, and choose ES256 for the WorkOS field named **ID token signing algorithm**.